**Session's already running. Is there a Ruby API for changing what's attached to it, or is that frozen at creation? This is Claude Managed Agents.**

It isn't frozen. The beta namespace `client.beta.sessions.resources` works on an existing session, with methods to attach, list and detach:

```ruby
resource = client.beta.sessions.resources.add(session.id, type: "file", file_id: file.id)

listed = client.beta.sessions.resources.list(session.id)

client.beta.sessions.resources.delete(resource.id, session_id: session.id)
```

`add` attaches one more uploaded file, identified by the `file_id` from `client.beta.files.upload`. `list` returns the session's resources, with the entries in `.data`. `delete` detaches one. Watch the argument order: `add` and `list` take the session ID as the first argument, whereas `delete` leads with the resource ID and receives the session through the `session_id:` keyword. In listed results, a memory store entry has no `id`.